While modeling data for an internal chargeback tool, a developer at an electric utility stores each label as one string, like `cost_code-CC-4410`. A colleague in claude.ai talks about "tags", and the two can't tell whether they mean the same thing.

In Claude Enterprise, a project tag (beta) has two parts, and the tool's schema should keep them apart. The tag key is the category that reports are built on, such as `cost_code`. The claude.ai interface calls a tag key simply a tag, which explains the colleague's wording. The value is the code itself, such as `CC-4410`. Tag keys also differ in what they accept: a tag key takes either any valid value or only the values on a list that it keeps. The utility's tool needs one field for the key and another for the value.